While auditing an auction site's bid-description writer, an engineer finds that its requests pair `claude-opus-4-8` with a setting that a former teammate added to make replies come back quicker:

```
speed: "fast"
```

That setting requests fast mode, and this combination had an end date. On October 30, 2026, Anthropic deprecated fast mode for Claude Opus 4.8 and set its removal for November 30, 2026. After removal, requests to `claude-opus-4-8` with `speed: "fast"` would return an error, so the description writer would fail rather than merely slow down.

The stated path for continuing to use fast mode was to migrate to Claude Opus 5.5. The engineer searches the codebase for every request that combines the Claude Opus 4.8 model ID with `speed: "fast"` and moves those requests to Claude Opus 5.5.